42Crunch API Security Testing, a plugin for Claude Code, is designed for AI-assisted development workflows. It provides what its Claude marketplace listing calls continuous guardrails, which take the form of a four-step loop written as audit->scan->remediate->validate. The order is audit first, then scan, then remediate, then validate. According to the listing, this loop ensures that APIs meet enterprise security standards before deployment.